**Replaying what an agent did during a run**

The team behind a board-game rules assistant copies every agent exchange into its own database so that testers can read past runs. The developer wants to drop that copy and give testers read-only access.

On Claude Models on Google Cloud (Anthropic managed), the IAM permission `sessions.get` covers this. It authorizes reading a session, its resources, its threads with their events and streams, and the session's event history and event stream:

```
GET /v1/sessions/{session_id}/events
GET /v1/sessions/{session_id}/events/stream
GET /v1/sessions/{session_id}/threads/{thread_id}/events
GET /v1/sessions/{session_id}/threads/{thread_id}/stream
```

The read-only predefined role `roles/claude.viewer` includes `sessions.get`, so granting it on the Google Cloud project lets testers follow runs without modifying them. That grant is broad: anyone with `roles/claude.viewer` can read every session's full event history, including sessions that other people started.